**Q: Which logs show why Claude Desktop's local Microsoft 365 connector let a labeled item through? I'd rather see evidence than guess.**

Two files in Claude Desktop's logs directory on the device have what you need. Start with `main.log` and look for a line that names the label list's field as you spelled it. The correct name is `sensitivityLabels`, the list of Microsoft Purview labels to block.

Next, open the connector's log, `mcp-server-office365-builtin.log`, and find the line for the item's type:

* `read_sensitivity_labels_observed` for files
* `mail_sensitivity_label_checked` for email

Compare that line's `observedLabelIds` with the label GUIDs in your list. The comparison shows whether Microsoft reported no label, or a different label, for the item.